A telecom's platform team is writing one internal guide to switching off individual agent abilities, for colleagues who use different SDK languages. The Python example passes plain dictionaries, and reviewers ask what to build where an SDK wants typed values.

In Claude Managed Agents (beta, header `managed-agents-2026-04-01`), per-tool settings live in the `configs` array (`Configs` in C# and Go) of the `agent_toolset_20260401` toolset. The SDKs type each entry by tool: it is a union with one member for every built-in tool, discriminated by `type` (`Type` in C# and Go).

When an SDK takes typed values instead of plain dictionaries or hashes, the array's element type is the union itself. The guide should say to build each entry from the member type for its tool, so an entry that disables `web_fetch` uses the `web_fetch` member. The typing leaves the serialized JSON unchanged:

```json
{ "name": "web_fetch", "enabled": false }
```